**What Allow images and PDFs by URL does not govern**

**Allow images and PDFs by URL**, a Claude Console organization setting, decides whether images and PDFs may be supplied to Claude with a `url` source. Its reach does not extend to web search, web fetch or the MCP connector. Those three features each come with a setting of their own, and all of them appear on the same **Capabilities** page of the Claude Console, where they are separate from the URL media switch.